A game studio runs its back-office tools on .NET. One of them, written in C#, should email team leads a weekly list of everyone in the studio's Anthropic organization, and the developer wants the whole membership without writing code to track where each batch ended.

Claude Platform's Admin API manages the organization and lists its members. The C# SDK exposes it under `client.Beta.Organization` in releases from August 26, 2026 on. The request is:

```csharp
client.Beta.Organization.Users.List(new() { Limit = 10 })
```

With the page from that request held in a variable named `page`, `Paginate()` walks the results and fetches later pages automatically:

```csharp
await foreach (var u in page.Paginate())
{
    // add u to the weekly email
}
```

Names in C# are PascalCase, so the parameter is `Limit` and the accessor chain reads `Beta.Organization.Users`.